**Where did `top_p` and `top_k` go after my Opus upgrade?**

*Migrated a coding assistant to Claude Opus 4.7 using Claude Code. My sampling settings vanished from the request and I got a suggestion about effort. Bug?*

That's intended. With Claude Opus 4.7 or Claude Opus 4.8 as the target, `/claude-api migrate` (the model migration subcommand of the `claude-api` skill) removes `temperature`, `top_p` and `top_k`, which it handles as a breaking parameter change for those two models.

The suggestion comes from a separate step, effort calibration, in which the skill recommends a starting value of `output_config.effort` for the target model. For coding and agentic use cases on Claude Opus 4.8 and Claude Opus 4.7, that value is `xhigh`, and a coding assistant fits the description. The skill offers `xhigh` as a starting point.